Bus timetables for a regional transit website live as files in a GitHub repository. Whenever routes change, a developer zips the files, hands them to an agent, copies the edits back, and opens a pull request herself. She would like the agent to do both ends of that chore.

GitHub access in Claude Managed Agents covers it through two mechanisms. First, repositories can be mounted in the sandbox, the environment where the session's tools and code run, so the agent works on the timetable files there. Second, the GitHub MCP server handles pull requests, so the agent can propose its changes for review. The mounted repository replaces the zip file, and the MCP server replaces her manual pull request step.